# Zoom Realtime Media Streams as a Backend Service

Zoom Realtime Media Streams (RTMS) gives an application real-time access to five kinds of live data: audio, video, transcript, chat and screen share. The data can come from Zoom meetings, webinars and Video SDK sessions. Anthropic's `knowledge-work-plugins` repository on GitHub contains a partner-built Zoom plugin for Claude, and that plugin's `zoom-rtms` reference skill gives Claude a specific architectural model of the product.

According to the skill, RTMS belongs on the server. Claude is told to treat it as a backend service that receives and processes media streams, and the instruction is stated flatly: "Do not model RTMS as a frontend-only SDK." The backend has three jobs. It ingests the audio, video, screen share, chat and transcript; it runs AI or analytics over that data; and it persists the results or forwards them elsewhere.

A user interface is optional in this design. When one is wanted, it can be an app built with the Zoom App SDK or a web dashboard. Either kind of frontend consumes stream data that the backend has already processed, delivered over a transport such as WebSocket or SSE, and other transports are also possible.

Processing has an external trigger. The backend waits for an RTMS start webhook event, an HTTP notification sent to its webhook endpoint, and begins stream processing only after that event arrives. The order of a running system is therefore fixed: the start webhook comes first, the backend then ingests and processes the media, and any frontend shows the processed output that the backend passes to it.